**Can't find `DeleteAgent` for Claude Platform on AWS. How do I stop anyone from removing or changing agents?**

You won't find it, because agents can only be archived; hard delete isn't supported for them. Archiving goes through `POST /v1/agents/{id}/archive`, authorized by the IAM action `ArchiveAgent`. That name doesn't begin with `Delete`, so a policy denying `aws-external-anthropic:Delete*` leaves archiving open.

Blocking every write route under `/v1/agents` takes a deny on these three actions:

```text
aws-external-anthropic:CreateAgent
aws-external-anthropic:UpdateAgent
aws-external-anthropic:ArchiveAgent
```